A coffee roastery's order-notes tool reads an undocumented field from Claude API responses and prints a label for it. The developer converts the value to text and guesses from its characters whether it was a number, a boolean or null.

Guessing is unnecessary with the Anthropic Java SDK. An undocumented property arrives as a `com.anthropic.core.JsonValue`, and its `accept` method takes a `JsonValue.Visitor`, an object with one method per JSON type. `accept` returns whatever the visitor method returns, a `String` in this case:

```java
import com.anthropic.core.JsonValue;

JsonValue extra = client.messages().create(params)
    ._additionalProperties()
    .get("secretProperty");

String label = extra.accept(new JsonValue.Visitor<>() {
    @Override
    public String visitNull() {
        return "null";
    }

    @Override
    public String visitBoolean(boolean value) {
        return "flag: " + value;
    }

    @Override
    public String visitNumber(Number value) {
        return "number: " + value;
    }
});
```

`params` is the request's `MessageCreateParams`. Types without an override go to `visitDefault`, which throws by default.